Six stages take an iOS meeting app from opening to teardown: (1) app launch and permission strategy, (2) SDK initialization and auth callbacks, (3) the join/start decision branch, (4) in-meeting event wiring, (5) background/foreground transitions and interruption recovery, and (6) leave/end and cleanup. That ordering is the "Core Sequence" given in the Meeting SDK iOS lifecycle workflow guide, which ships with the partner-built Zoom plugin for Claude in the GitHub repository anthropics/knowledge-work-plugins.